When a Zoom Cobrowse integration takes its PIN from somewhere other than the customer SDK's `pincode_updated` event, for instance a provisional or debug value in a backend record, the mistake has a recognizable symptom. The Cobrowse 5-Minute Preflight Runbook of the Zoom plugin for Claude gives the common sign as the message `Pincode is not found`, or error `30308`.